**Improving the accuracy of Claude's answers about images**

When answers about a picture are less accurate than needed, the wording of the prompt is the place to work. Guidelines can be added, the task can be broken into analysis steps, or the request can include a worked example (one-shot) or several of them (multi-shot). None of this is special to visual input. These are the ordinary prompt engineering techniques used with text, and the Claude Academy course "Claude with Amazon Bedrock" teaches that they carry over to Claude's vision and can raise its accuracy dramatically.